An IAM role with a path in its ARN cannot assume the transcripts role that Enterprise Frontier Safeguards (EFS) on Claude Platform creates for a customer-held Amazon S3 bucket, even if it lives in Anthropic's AWS account `804820989669`. Neither can a role outside Anthropic's AWS organization, nor a session whose source identity (the label for its job) is anything other than `anthropic-efs-transcripts`, `anthropic-efs-transcripts-removal` or `anthropic-efs-transcripts-check`. The CloudFormation template's trust policy for `anthropic-efs-${RoleDigest}-transcripts` admits only pathless Anthropic roles whose names fit `anthropic-storage-broker-*`.